Graduate students use a thesis helper that edits their LaTeX files, runs plotting scripts and clicks through a PDF viewer. It was built on Claude Opus 4.1, and its "revert" button depends on the model's file-editing tool undoing the last change.

Upgrading from Claude Opus 4.1 or earlier to Claude Fable 5.2 requires the latest versions of three tools: text editor, code execution and computer use. The text editor must be named `str_replace_based_edit_tool`, and any code that uses its `undo_edit` command has to be removed. The revert button can't rely on that command anymore.

For computer use, the version matters by platform. Claude Fable 5.2 returns a 400 error for `computer_20251124` everywhere except Amazon Bedrock. On the other platforms, the helper declares `computer_toolset_20260801` in requests to `claude-fable-5-2` and updates its agent loop for the toolset.